**Q: Claude Cowork interviewed me and the PRD looks polished. Since it's built from my answers, I can send it straight to design review, right?**

Check it first. Claude Cowork fills gaps in a PRD (product requirements document) with reasonable guesses, and unchecked guesses are what design review catches. Two checks matter before you send it. First, read the draft's goals and non-goals against what you said in the interview. Second, confirm that every flagged open question is one you actually left open. Where the draft states something you didn't decide, fix it, and then send the PRD to review. Adding "flag anything you're not confident about" to your prompt also shows you where to start looking.